**`uploadToGCS` in the Zoom plugin**

`uploadToGCS` is the Google Cloud Storage example in the Recording Download Pipeline of the partner-built Zoom plugin (anthropics/knowledge-work-plugins). It uses `@google-cloud/storage`, obtains `gcsFile` from `bucket.file(filePath)`, and opens `writeStream` with `gcsFile.createWriteStream()`, passing `resumable: true`, an option commented "Important for large files". The Zoom download stream, `response.data`, is piped into it. The returned promise resolves with the `gs://` path on `finish` and rejects on `error`:

```javascript
response.data.pipe(writeStream)
  .on('finish', () => resolve(`gs://your-recordings-bucket/${filePath}`))
  .on('error', reject);
```